An irrigation controller for orchards gives Claude tools to read soil sensors and open valves, plus lengthy watering rules. Wanting both reused between calls, the developer has started copying the tool descriptions into the instructions so that everything lives in one reusable block.

That workaround is unnecessary with prompt caching on the Claude API. A request renders `tools` first, `system` second and `messages` last. A breakpoint, set with `cache_control`, covers the rendered prompt up to its position, so one marker on the final system text block caches the tool definitions and the system prompt together as a single prefix.

```json
"system": [
  {"type": "text", "text": "<watering rules>", "cache_control": {"type": "ephemeral"}}
]
```

The tools stay in `tools`. Because they come first in that prefix, a different tool in the list invalidates the cached system prompt as well.